**Not sure Anthropic can even reach our OIDC provider's keys from outside. How do I find out early?**

Select **Verify issuer** in the Claude Console's **Connect workload** wizard, the guided setup for Workload Identity Federation. It's an optional dry run of the issuer configuration, and it happens before the wizard creates the issuer, service account or federation rule.

The check confirms that Anthropic can fetch and parse the JWKS, the public key set used to verify your provider's JWT signatures, from the URLs you entered. An unreachable endpoint or a configuration mistake shows up at that point, while no resources exist yet.